A TypeScript developer at a recruiting platform builds tool settings for a hosted sourcing agent with one generic helper that produces the same object shape for every tool. After reading about an update, she wants to know whether her deployed requests will break and whether the helper needs rework.

The update of August 19, 2026, to Claude Managed Agents defined how entries in the `agent_toolset_20260401` `configs` array are described. Each entry was identified by its `name` and typed by an optional `type`. Requests passing only `name`, `enabled`, and `permission_policy` continued to work, so her deployed requests are unaffected if they use just those fields.

The helper deserves a look. In the typed SDKs, `configs` entries became per-tool types. Tools also gained their own fields in that update: `web_fetch` accepted `max_content_tokens`, and `web_search` accepted `user_location`.